**A prompt edit skipped without a test**

Half a task of predicted gain was too little to justify an evaluation run, so one proposed prompt edit on tau2-bench retail was never tried: adoption required 2 tasks. The same search protected quality with a minimum of 43 passes out of 57, rounded up from 74.0%, which sat 2 points beneath the 76.0% Claude Opus 5 start. A second search, from Claude Sonnet 5, demanded 45 of 57 (78.9%) and a 15% saving. These floors and gates governed Anthropic's September 6, 2026 runs of `hillclimb`, the Claude API skill's configuration search.